Bucket notification settings on an Amazon S3 Case bucket are not the recommended way to get Safety Case alerts in Enterprise Frontier Safeguards (beta). A Safety Case is Anthropic's request to investigate a set of messages. The setup file asks you not to edit the bucket's configuration after you deploy it, with one exception: setting `ReviewExpiryDays`. Scheduled listing with `ListObjectsV2`, or CloudTrail data events matched in Amazon EventBridge, gives alerts without touching the bucket.